`-o cma_server-<old-version>.dump.age` names the file that the `age` encryption tool writes when you back up the database of self-hosted Claude Managed Agents before an upgrade. Kubernetes and Docker Compose deployments both pipe their `pg_dump` output into this command:

```bash
age -r "$(cat cma-backup.agepub)" -o cma_server-<old-version>.dump.age
```

Here `cma-backup.agepub` is the public backup key and `<old-version>` is the number of the release you're leaving. Choose a name that no file has yet, because `age` overwrites existing files. Encryption is needed because the dump contains all session history in plain text.